**Q: I'm the office manager at a small nonprofit and somehow I ended up with our Claude admin login. Is Anthropic's "Claude IT Setup for Nonprofits" webinar only for real IT people?**

No, you are one of the people it was designed for. Anthropic describes "Claude IT Setup for Nonprofits" as a working session for the person who administers Claude at a nonprofit, "whether that's an IT lead, Security, or the staffer who ended up with the admin login." The intended audience is defined by who runs the organization's Claude setup, whatever that person's job title is. The webinar is offered on demand. Its featured speakers are Aarushi Karandikar (Applied AI at Anthropic) and Steve Simon (Member of Technical Staff at Anthropic).